# How to read the Compliance API Activity Feed incrementally with a cursor

The Activity Feed of the Claude Compliance API (`GET /v1/compliance/activities`) can be read incrementally: the client saves a cursor from one response and sends it on a later request. The Compliance Access Key or Admin API key needs the `read:compliance_activities` scope.

**1. Send the saved cursor as `before_id`.** Its value is the `first_id` of a previous response, passed unchanged. The request returns activities newer than that cursor.

```bash
# before_id is the first_id from a previous response
curl --fail-with-body -sS -G \
  "https://api.anthropic.com/v1/compliance/activities" \
  -H "x-api-key: $ANTHROPIC_COMPLIANCE_ACCESS_KEY" \
  -H "anthropic-version: 2026-10-21" \
  --data-urlencode "limit=5000" \
  --data-urlencode "before_id=activity_01DeFgHjKmNpQrStUvWxYzAb"
```

**2. Repeat until `has_more` is `false`.** A catch-up loop, which fetches everything recorded since the last poll, looks like this in pseudocode:

```text
cursor = stored_cursor
loop:
  page = GET /v1/compliance/activities?before_id={cursor}&limit=5000
  store(page.data)
  if page.first_id is not null:
    cursor = page.first_id
  if not page.has_more: break
persist(cursor)
```

Every page sits next to the cursor that was sent, so the loop moves toward the present one page at a time. While `has_more` is `true`, newer pages between this response's `first_id` and now remain unread.

**3. Save the cursor last.** Persist it only once `has_more` is `false`. The next run starts from that value, and it stays valid if the API key is rotated in the meantime.

**4. Reverse the direction for a backfill.** To walk the opposite way, save `last_id` and send it as `after_id` instead.